**The `container` parameter and Agent Skills**

`container` is the Claude Messages API request parameter through which Agent Skills are enabled. Agent Skills give Claude specialized expertise for tasks such as creating documents. Inside `container`, the `skills` array holds one object per Skill, and that array determines which Skills Claude can use for the request. This Python SDK argument makes Anthropic's PowerPoint Skill available:

```python
container={
    "skills": [{"type": "anthropic", "skill_id": "pptx", "version": "latest"}]
}
```

The same request must also enable the code execution tool in `tools`, because Skills require code execution.